**A bookmark that goes stale in quiet months**

A hospital facilities team has an agent listening for rare, top-severity incidents. Weeks pass without one, and their developer, who saves a position only when an alert arrives, fears that it will become too old for the upstream system to resume from.

In the MCP Events extension (SEP-3415, created 2026-10-05, status Final), every `events/subscribe` response for a webhook subscription, including refreshes, returns a `cursor`. It is a watermark: everything at or before it has been acknowledged or abandoned. Saving it advances the client's position during quiet periods, so the cursor doesn't fall outside the upstream's retention window.

Persisting it is safe even while deliveries are in flight, because it never advances past unacknowledged events and so never skips anything. The developer should store the response cursor after each refresh. For event types that don't support replay, it is `null`.